**Q: I do web security work. I assume Anthropic tested Claude in Chrome against injections that a human would never notice, like hidden form fields. Did it?**

A: It did. Anthropic reported in August 2025 that it ran special red-teaming and mitigations focused on attacks specific to the browser. These included malicious form fields hidden in a webpage's Document Object Model (DOM) and invisible to humans, along with injections through URL text and tab titles that only an agent might see. On a "challenge" set of four browser-specific attack types, the new mitigations for Claude in Chrome reduced the attack success rate from 35.7% to 0%. That 0% applies to the challenge set; the broader prompt injection test stood at 11.2% with mitigations.